**How to record field work in AGRI through Claude**

The agri-mcp.tcit.cl connector lets Claude act inside AGRI, a cloud farm-management platform. These steps cover the field side of the work: tasks, crews, harvest and irrigation.

1. **Review and create tasks.** Ask Claude to review existing labor and machinery tasks or to create new ones. The listed tools include `agri_create_tasks` and `agri_create_machine_tasks`.
2. **Confirm what the crew did.** Claude can confirm daily crew work. The tool for confirming tasks is `agri_confirm_tasks`.
3. **Register harvest and irrigation.** Claude can enter harvest tags and irrigation records. The tool list includes `agri_create_harvest_tags` and `agri_create_watering_control`.
4. **Handle stock and approvals when they come up.** `agri_adjust_inventory` adjusts stock, and `agri_authorize_purchase_order` authorizes a purchase order.
5. **Add other operational records as needed.** The remaining create tools for such records are `agri_create_application_orders`, `agri_create_budgets`, `agri_create_goods_issues`, `agri_create_goods_receipts`, `agri_create_invoices` and `agri_create_purchase_orders`.
6. **Expect a question before a deletion.** The connector marks its read tools as read-only and its delete tools as destructive. The purpose of the marking is that Claude asks before it makes an irreversible change, so a request to remove an entry should be met with a question first.